Calling Claude Sonnet 4.6 through Amazon Bedrock's InvokeModel or Converse API means using the `bedrock-runtime` endpoint, where models have Bedrock-style IDs. The plain `claude-sonnet-4-6` string from the Claude API is not the ID there. A developer working on Amazon Bedrock names Claude Sonnet 4.6 with this identifier instead:

```
global.anthropic.claude-sonnet-4-6
```